**SSH and WSL sessions: where deny rules for Desktop's tools go**

SSH sessions and WSL sessions in the Claude Desktop Code tab each have their own placement for the deny rules that block Desktop's own tools. These rules are `permissions.deny` entries that name the MCP servers Desktop adds to a session. With an SSH session, the entries belong in the managed settings that apply on the remote machine. With a WSL session, the administrator extends the organization's Claude Code managed settings to WSL so that the rules reach it.